**Q: I'm fairly new to this. I'd like to call Claude Opus 5 from a Go service, and I've also seen `tool_change` events mentioned. When did the SDK get those?**

Both arrived together. Version 1.61.0 of the Anthropic Go SDK (anthropic-sdk-go), released 2026-07-24, added the `claude-opus-5` model, which is the identifier for Claude Opus 5. The same release added tool addition blocks, tool removal blocks and `tool_change` events. Use 1.61.0 or later and you have SDK support for all of them. Don't confuse `claude-opus-5` with `claude-opus-5-5`, a different model that the Go SDK added later, in version 1.75.0 (2026-09-22).